**Iterating over `webhooks.list()` in Python**

`client.beta.organization.webhooks.list()` in the Anthropic Python SDK returns something you can loop over, with one item per organization webhook endpoint (Claude API, beta), a URL registered for your organization's events. The client here reads an Admin API key from `ANTHROPIC_API_KEY`:

```python
client = anthropic.Anthropic()

endpoints = client.beta.organization.webhooks.list()

for endpoint in endpoints:
    print(f"{endpoint.id}: {endpoint.url} ({endpoint.state})")
```

Each printed line shows the `wep_`-prefixed ID, the destination URL, and `enabled` or `disabled`. The SDK supplies the `webhooks-2026-10-07` beta header.